OAuth authentication belongs on each Model Context Protocol (MCP) server behind a Claude Enterprise MCP tunnel, because the tunnel itself does not authenticate callers. The tunnel does serve only the organization that created it, but that restriction is not a substitute for authentication at the server. If the authorization server is on the private network as well, OAuth sign-in can be set up to run through the tunnel.